A journalism school's curriculum committee has asked Leila to propose what graduates should be able to do now that AI handles some routine newsroom work. Her draft so far lists only what might be dropped, and she needs the other side of the picture.

The exercise "Exploring AI's Impact on Your Curriculum", found in Claude Academy's course on teaching AI Fluency, guides an educator through that side in a conversation with Claude. Leila uses it to do three things:

- Identify which human skills become even more crucial as AI handles routine work.
- Consider where human-AI collaboration could add the most value in her field.
- Discuss what new competencies students need to work effectively with AI in her discipline.

She raises each point with Claude in terms of journalism and carries the results into her proposal.